Removing a Slack workspace from Claude Tag erases the workspace's Claude data permanently, so an admin should be sure before doing it. Claude Tag is the Team and Enterprise product that puts Claude in Slack channels. The same place that disconnects a workspace is also used to pair an additional one: open `claude.ai/admin-settings/claude-tag`, select **Slack** on the **Channels** tab, and go to **Connected workspaces**.